**Am I right that launch-your-agent burns more tokens than a dedicated agent doing the same job?**

Yes. The README of Anthropic's launch-your-agent repository says so directly. It calls launch-your-agent an educational skill, one that walks you through composing managed-agent primitives to solve your problem. Primitives here are the building blocks of Claude Managed Agents. Since the skill explains each step as it goes, it is more token-intensive than a purpose-built agent would be. The extra token use comes from those explanations, which belong to the skill's teaching role in Claude Code.